Version `bash_20241022` of the bash tool, which lets Claude request shell commands through the Claude API, is tied to a single model: the October 2024 release of Claude Sonnet 3.5, which is retired. It comes with two further conditions. Every request that uses it has to carry the header below, and the SDK makes it available only in the beta namespace. New work belongs on `bash_20250124` instead.

```text
anthropic-beta: computer-use-2024-10-22
```